# How to manage a long conversation in the Claude Code VS Code extension

These steps apply to the chat panel of the Claude Code VS Code extension. Commands that begin with `/` are typed in the prompt box.

1. **Mark responses worth returning to.** Hover over a response and click **Bookmark response**. Later, type `/bookmarks` and select one to reread the current session's bookmarks next to the conversation.
2. **Find an earlier passage.** Click in the chat panel, then press `Cmd+F` (Mac) or `Ctrl+F` (Windows/Linux). Searching in the sidebar depends on the **New Look** setting and on extension version 2.1.339 or later.
3. **Watch how full the conversation is.** The context indicator in the prompt box shows the share of the context window in use. By default it stays hidden until more than half is used.
4. **Compact early if you prefer.** Compaction happens automatically when the conversation needs room. To trigger it before that point, type `/compact`.
5. **Check the clock icon before resuming.** This icon, also in the prompt box, tracks the expiry of the prompt cache. Once the cache has expired, the next response can take longer and cost more.
6. **Take text out of the panel.** For a single response, hover over it and click **Copy response**, or type `/copy` to get the latest one. For the entire conversation, type `/export`, which copies it as plain text or saves it to a file.